Nadia runs IT for a logistics firm on an Enterprise plan. Her data team complains that Claude Code began refusing a command sometime last week, and she wants to see what their policy looked like before and who changed it.

Claude Code group configurations, the per-group sets of server-managed settings, keep a version history. The catch-all, which covers members who match no group configuration, keeps one too. On claude.ai, Nadia goes to **Organization settings > Claude Code > Managed settings**, opens the data team's configuration and selects the **Advanced** tab. The version menu sits beside `settings.json`, and she chooses an entry by when it was saved and who saved it, then reads its settings. The same menu is where she would restore a version.

One entry is attributed to **Unknown organization member**. That label appears when the person who saved the version has left the organization.